**When the page rebuilt itself**

A script replaces most of a page's DOM, and the next browser call names an element tag your application no longer recognizes. The Claude API cannot catch this, so your code answers that call with an error:

```json
{
  "type": "tool_result",
  "tool_use_id": "toolu_01D7FLrfh4GYq7yT1ULFeyMV",
  "toolset_name": "browser",
  "is_error": true,
  "content": "Error: ref_3 is stale or not found on the current page. Re-read the page to get fresh references."
}
```

A supported model like `claude-haiku-5-5` then re-reads the page. The browser use tool (`browser_toolset_20260801`) calls this a stale reference; navigation causes it too, and references never carry across tabs.